**Q: First time touching AWS permissions for Claude. What should I ask our admin to grant so I can read the Activity Feed?**

A: Ask for the IAM action `ListComplianceActivities`. An IAM action is the named permission that an AWS policy allows, and this one authorized the Activity Feed of the Compliance API on Claude Platform on AWS.

The feed is served at this endpoint:

```
GET /v1/compliance/activities
```

It reached Claude Platform on AWS on June 9, 2026. Give your admin the exact action name along with the endpoint, so that the policy for your identity covers the call you plan to make.